Warehouse pickers at a logistics firm need a chat helper for handheld scanner problems. The developer has how-to notes and access to Claude, but no plan for arranging the prompt.

Anthropic's IT support example offers an order for a prompt that grounds Claude in retrieved reference text. Its five parts are a role tied to the knowledge base, the entries in a `<kb>` block, a rule to check them first, a required response format, and a request that Claude write and answer its own test questions.

```text
You're our Scanner Support AI that draws on knowledge base data. Here are entries from your knowledge base:

<kb>
  <entry>
    <id>1</id>
    <title>Re-pair a scanner</title>
    <content>1. Hold the trigger
2. Scan the dock code</content>
  </entry>
</kb>

When helping users, always check the knowledge base first. Respond in this format:

<response>
  <kb_entry>Knowledge base entry used</kb_entry>
  <answer>Your response</answer>
</response> Write some test questions for yourself and answer them using the knowledge base.
```

The entries fix the content, and the template fixes the shape.